**The printed page says "iv" but my viewer says 4. Which goes in the prompt?**

*Also, does it matter where the document sits in the message I send to Claude?*

Use 4. When a prompt refers to pages of a PDF, give the logical page numbers, meaning the ones your PDF viewer displays. Position matters too: for best results with the Claude Messages API, the PDF comes before the text of the request. In Python, with `pdf_data` holding the base64-encoded file, the `content` list reads:

```python
[
    {
        "type": "document",
        "source": {
            "type": "base64",
            "media_type": "application/pdf",
            "data": pdf_data,
        },
    },
    {"type": "text", "text": "Summarize page 4."},
]
```